**Q: From a script, how can I tell which Claude Code plugins my organization requires? Also, we enabled a plugin for everyone and nobody got the approval dialog. Expected?**

For the script, read the JSON plugin list:

```
claude plugin list --json
```

Claude Code 2.1.335, released December 3, 2026, added `requiredByOrganization` to that output for plugins your organization requires.

The missing dialog is expected too. In the same release, the managed settings approval dialog stopped showing when an organization only enables a plugin. Note the word "only": the change covered the case in which enabling a plugin is all that the organization did, and the release described no change to the dialog for other cases.